A systems administrator was recently added to the small group that manages Claude for her whole agency. She is looking at the screens for one office's users and can't find the way to the agency-wide ones.

In the Claude for Government portal, the agency-wide screens are the tenant view, and the tenant is the agency's overall deployment. Tenant administrators reach that view from the **Switch to tenant view** link in the footer of the organization admin view. She scrolls to the bottom of the organization admin view and selects that link.

Where other people arrive depends on their role. Organization owners land on the organization admin view, and members with no administrative role land on their account view. Only tenant administrators can reach the tenant view.